A product manager at a company with several Zoom-based apps has been told that the team could run diagnostic checks on users' devices and networks, and she wants to know where such checks would actually be useful. The probe-sdk skill in the partner-built Zoom plugin, a Claude plugin kept in Anthropic's knowledge-work-plugins GitHub repository, lists five high-level scenarios for the Zoom Probe SDK:

1. Meeting Pre-Join Readiness Gate: diagnostics run before the Meeting SDK join button appears.
2. Video Session Quality Predictor: results shape Video SDK session defaults.
3. Support/Triage Diagnostic Capture: the final report goes to the helpdesk.
4. Managed Device Certification: automated checks cover approved browsers and devices.
5. Incident Response Validation: tests run from affected geographies during alerts.

She can match each product need to one of these five and plan the work from there.